Using Claude through Amazon Bedrock calls for no Anthropic organization, so teams migrating away from it take on something new. A fresh organization gets created at sign-up, and converting an existing one isn't possible. These rules belong to the Anthropic-operated offering that covers all AWS commercial regions, Claude Platform on AWS.